After his agent audits a codebase, Olu's dashboard needs the findings as fields it can store. He currently asks for a tidy list in the prompt and then picks the reply apart with regular expressions, which break whenever the wording shifts.

Structured outputs in the Claude Agent SDK fit this case. A structured output schema describes the shape the agent's output should take, and the option that sets it is `outputFormat` in TypeScript or `output_format` in Python. Olu writes a schema for his findings and supplies it through that option in the object he passes to `query()`: `Options` for TypeScript, `ClaudeAgentOptions` for Python.

It is a different option from `systemPrompt` / `system_prompt`, which sets the agent's instructions. Olu can keep his audit guidance there and put the schema in `output_format`.